GitHub Actions can automate publishing a Model Context Protocol (MCP) server to the MCP Registry. It is an alternative to handling each publish by hand from a terminal, where a developer creates `server.json`, authenticates with the Registry, and then runs `mcp-publisher publish` with the official CLI tool. The MCP Registry is currently in preview, so breaking changes or data resets may occur before it reaches general availability.